Two prerequisites serve as defaults for nearly every social studies lesson that Claude differentiates: content vocabulary, and sourcing treated as a taught routine. Below-level scaffolds are grounded in this pair. Fixed defaults are used because explicit prerequisite mappings, which the Learning Commons Knowledge Graph offers for math, are not provided for social studies standards, as Anthropic's `k12-lesson-differentiation` skill explains in `references/social_studies.md`.